**What comes back for a deleted project, or one that isn't ours?**

*I'm writing error handling for a service that sets project tags through the Admin API. Our ID list may contain deleted projects, and maybe a few from a partner's organization. What status should I expect?*

Expect `404` in both situations. A request to the project tag endpoints for a deleted claude.ai project returns a `404` error, and so does a request for a project belonging to another organization. The status code alone therefore won't tell you which case you hit.

Archived projects don't belong in this group, because their tags can be read and set normally. All of this applies to the beta Admin API for project tags, which eligible Claude Enterprise organizations use to label projects with codes like `cost_code` for usage and cost reporting.